`/claude-api latency-optimize` accepts two outcomes that contain no speedup. The first, "can't tell", is reported when the difference between the current setup and a change lies inside the measurement noise. The second, "no changes recommended", is reported when that is what the investigation of the Claude API application found. The third ground rule of this claude-api skill workflow counts both as results in their own right.